Loan officers at a credit union receive portfolio data as spreadsheets, and a Python developer has been asked for an agent that analyzes them following the lending team's written method. That method has already been uploaded through the Skills API and has the ID `skill_abc123`.

In Claude Managed Agents, both needs are met by skills: reusable resources of domain expertise that the agent uses automatically when they are relevant. With the Python SDK, they go in the `skills` list of `client.beta.agents.create`, a call that uses the `managed-agents-2026-04-01` beta:

```python
agent = client.beta.agents.create(
    name="Financial Agent",
    model="claude-opus-5-6",
    system="You are a financial analysis agent.",
    skills=[
        {"type": "anthropic", "skill_id": "xlsx"},
        {"type": "custom", "skill_id": "skill_abc123", "version": "latest"},
    ]
)
```

The `"anthropic"` dictionary names the pre-built Excel skill, `xlsx`. The `"custom"` dictionary points to the lending method by its ID. Its `"version": "latest"` is optional and matches the default.